`Q2_2024_Financial_Forecast.md` is a sample output report in Anthropic's claude-cookbooks GitHub repository, stored at `claude_agent_sdk/chief_of_staff_agent/output_reports/Q2_2024_Financial_Forecast.md`. It belongs to the Chief of Staff agent example, part of the repository's recipes for building agents with the Claude Agent SDK. The report is a financial forecast for the second quarter of 2024, written for TechStart Inc. TechStart Inc is a made-up example company, so every figure in the file is sample data and describes no real business.